The `sk-ant-oat01-` prefix begins the `access_token` value that a successful Workload Identity Federation (WIF) exchange returns. In WIF, a workload, such as one on Google Cloud holding a Google-signed identity token, exchanges that token at `POST /v1/oauth/token` for short-lived Claude API access. Alongside `access_token`, the successful response includes `expires_in`, whose unit is seconds. The workload then calls the Claude API with the returned access token.